**`permission_prompt` (Claude Code `Notification` hook matcher)**

`permission_prompt` is a value for the `matcher` field of a `Notification` hook, a shell command Claude Code runs when it sends a notification. It fires when Claude needs your approval for a tool use or for a sandboxed command's network request, once the prompt has waited about six seconds. Claude Desktop, the VS Code extension and other hosts that answer permission requests through the Agent SDK use different timing than a terminal does. In terminal sessions, the network-request case needs Claude Code v2.1.246 or later.

```json
{
  "hooks": {
    "Notification": [
      {
        "matcher": "permission_prompt",
        "hooks": [
          { "type": "command", "command": "notify-send 'Claude Code' 'Claude Code needs your attention'" }
        ]
      }
    ]
  }
}
```